Sazabi is an AI-native observability and security platform with a listing in the Claude marketplace. The listing offers a connector that links Claude to the platform. Through it, a user can search production logs, investigate reliability and security issues, and get root causes, all without leaving Claude. The listing's own summary calls the product "AI-native observability and security."